**Style question: how should nested options be written when calling Claude from PHP? My instinct is underscores between words in array keys.**

The idiomatic style in the Anthropic PHP SDK is array-shape syntax, meaning plain PHP associative arrays, with camelCase keys. The prompt caching marker on a system text block is written `cacheControl`:

```php
system: [
    ['type' => 'text', 'text' => $longSystemPrompt, 'cacheControl' => ['type' => 'ephemeral']],
],
```

The thinking budget inside `thinking:` follows the same pattern and is written `budgetTokens`:

```php
thinking: ['type' => 'enabled', 'budgetTokens' => 1024],
```

That second shape is for models older than the 4.6 generation. It is deprecated on Claude Opus 4.6 and Sonnet 4.6, and it returns a 400 on Opus 4.7+, Sonnet 5+ and Fable / Mythos 5/5.1/5.2.